**Q: One of our Claude Tag Slack workspaces shows an `environment_id` that starts with `ccpool_` instead of `env_`. I'm guessing that's a self-hosted runner pool and not a bad value?**

Your guess is correct. The Claude Tag `environment_id` setting, as returned by the `anthropic_beta_claude_tag_slack_workspaces` data source in the Anthropic Terraform provider (public beta), can hold two kinds of identifier. A value starting with `env_` names the environment that Claude's sessions run in. A value starting with `ccpool_` identifies a self-hosted runner pool. When more than one settings level sets it, for example the organization's Slack defaults and the workspace, the nearest level that sets `environment_id` decides.